**Signed in twice today. Gem still unauthorized. What's left to check?**

*`anthropic` Ruby gem, credentials from `ant auth login`. I renewed with `ant models list`, then did a complete new login. The 401s continue.*

Check whether the two programs are looking in the same place. The usual fix for an expired sign-in is the one you already tried, since the gem, through at least version 2.22.0, reads the sign-in without ever renewing it. When the 401 survives that fix, the `ant` CLI and the gem may be reading different config folders, so the renewed sign-in sits somewhere the Ruby client doesn't read.

The setting to inspect is `XDG_CONFIG_HOME`. Look at its value where you run `ant` and where your Ruby process runs.